**Q: I don't want to take tools away from Claude Desktop, I just want a person to okay certain calls each time. Possible?**

Yes, with `builtinToolPolicy`, a managed-configuration key for third-party (3P) deployments since version 1.8089.0. It's an object that maps a built-in tool name, or a rule like `Bash(curl *)`, to a value. The value `ask`, labelled "Always ask," requires the user's approval for every matching call:

```json
{ "builtinToolPolicy": { "Bash": "ask" } }
```

Any "always allow" choice that users saved for that tool is switched off as well. Tool names, rules and limits are the same ones that apply to `disabledBuiltinTools`, which is the key to use when you want a tool blocked outright.